**Clearing stale tasks and finding memory gaps**

Task items go stale, and Claude's workplace memory of people, projects and terminology can have gaps. Anthropic's productivity plugin, published in the knowledge-work-plugins GitHub repository, addresses both with one command that triages the stale items and inspects memory for what is missing. Syncing from external tools is a third action, performed only if applicable. The command to type is `/update`.